**Q: When does alts-brief let Claude call iCapital or Addepar tools itself?**

In four cases only, before the brief is written. The alts-brief skill in Anthropic's Claude for Financial Advisors plugin normally sends each platform read to a `source-extract` subagent. Claude is told to do a read inline when that dispatch errors, is refused because the concurrent-subagent limit is reached, returns `CANNOT CALL`, or hasn't come back by the time Claude would otherwise end its turn. The inline read uses the same platform, the tools Claude found for it and the same schema, and its result enters the brief exactly as a returned block would. Claude is instructed never to read a platform inline in place of its dispatch, ahead of it, or to check a client's name.